A furniture retailer runs its back end on Google Cloud and wants a chat assistant that helps customers furnish a room and fill a cart. The team likes Claude for commerce, Anthropic's open-source blueprint for a customer-facing shopping agent and an operator-facing merchant agent, but wonders whether it only works against the Claude API.

It works in more places than that. The blueprint implements each agent on three runtimes, and two of them, the Messages API and the Claude Agent SDK, run against the Claude API, Amazon Bedrock, Claude Models on Google Cloud (Google managed), or Microsoft Foundry, or through your own gateway.

The retailer picks either of those two runtimes and points it at Claude Models on Google Cloud. The deployment guide in the repository at github.com/anthropics/commerce-agents shows where each path selects its platform and which model ID format each expects.